Game studios pay for a dialogue sandbox where their writers type any scene idea and Claude answers with freeform lines. The vendor's developer hopes a single approval from Anthropic will extend to every studio on the customer list.

The program in question is Enterprise Frontier Safeguards (EFS), which is in beta, and its application treats this sandbox as a promptable offering. That term describes a product built on Claude in which people outside the company prompt the model and get open-ended responses. The vendor can still apply, and the application covers its internal use, but the sandbox falls outside it.

Each studio therefore needs to apply on its own, either for EFS or for Legacy zero data retention (Legacy ZDR). The one exception arises when Anthropic lets the vendor check customer eligibility itself.